# Troubleshooting custom skill uploads and updates

These entries apply to the Claude Cookbook's Python notebook "Building custom Skills for Claude" (October 15, 2025). A custom skill is a folder of your own expertise uploaded for Claude to use, and `client` is an `Anthropic` client.

**"Skill directory not found" appears when uploading the Financial Modeling Suite.**
The notebook looks for `creating-financial-models` inside `custom_skills`, which sits in the parent of the working directory. Confirm that the folder exists there. Among its contents are `dcf_model.py`, the discounted cash flow valuation model, and `sensitivity_analysis.py`, the framework for sensitivity analysis.

**You can't tell which skills exist or which version is current.**
Run the notebook's own listing helper:

```python
my_skills = list_custom_skills(client)
if my_skills:
    for skill in my_skills:
        print(skill["display_name"], skill["skill_id"])
        print(skill["latest_version_id"], skill["created_at"], skill.get("updated_at"))
else:
    print("No custom skills found in your workspace.")
```

Each workspace skill is reported with its name, ID, current version (`latest_version_id`) and creation time. The notebook reads `updated_at` with `.get()` because that value may be missing.

**You edited a skill's files and aren't sure what comes next.**
Editing is the first of two steps. When the notebook adds healthcare industry benchmarks to its Financial Analyzer skill, it modifies `interpret_ratios.py` in `analyzing-financial-statements` and afterward creates a new version of that existing skill.

**An enhancement turned out to be a mistake.**
Custom skills are versioned. The purpose of versioning is to preserve a record of changes and to allow rolling back to an earlier version.